**Work queue statistics from the command line with an API key**

With an environment ID in `ENVIRONMENT_ID` and an Anthropic API key in `ANTHROPIC_API_KEY`, one curl command fetches the work queue statistics for that environment:

```bash
curl https://api.anthropic.com/v1/environments/$ENVIRONMENT_ID/work/stats \
    -H 'anthropic-version: 2026-10-21' \
    -H 'anthropic-beta: managed-agents-2026-04-01' \
    -H "Authorization: Bearer $ANTHROPIC_API_KEY"
```

The key travels in the `Authorization` header, the version header is `2026-10-21`, and the beta header is `managed-agents-2026-04-01`. This command is a GET request to the Claude API's beta endpoint Get Queue Statistics.